**Q: Is Anthropic Human Review opt-in or opt-out?**

It depends on the kind of Claude Platform workspace. For a new workspace on Anthropic-managed storage it's opt-out: review starts on, so a small, specialized Anthropic team can review what automated safety monitoring finds in your prompts and responses until it is turned off. Enterprise Data Controls, in beta on Claude Platform, allows turning it off on that storage.

For a workspace that uses Enterprise Frontier Safeguards, there's no choice to make. Anthropic Human Review is always off there, and your own team gets a Safety Case to review instead of Anthropic's team.